A security reviewer trimming the outbound allowlist for Claude Desktop with Claude for Government spots `downloads.claude.ai` and proposes removing it, reasoning that the app is already installed.

The app still uses that host for two components. One is the agent helper, which Chat, Cowork, and Code all need. The other is the Cowork workspace, which Cowork tasks and Advanced file analysis in Chat need. Claude Desktop downloads each one from `downloads.claude.ai` whenever the device does not already have the version that the app needs.

The reviewer should leave the host allowed for devices that fetch these components over the network. The offline installer is the other source: it includes both the agent helper and the Cowork workspace.